**I've built a few agent systems, and I'm curious how Ambral handles so many kinds of customer data. Is it one big agent reading everything?**

No. Ambral, a YC W25 startup doing AI-powered account management, divides the work by data type. As Anthropic described in November 2025, CTO Jack Stettner built the core research engine with the Claude Agent SDK around Claude sub-agents. In his words, "for every type of data we have a dedicated sub-agent which is an expert in understanding that data." The same foundation backs both users chatting with the system and the automations Ambral builds for customers. The sub-agents retrieve and reason across usage data, Slack messages, meeting transcripts and product interactions.